**Do I have to strip out old Claude Fable 5 thinking blocks before pointing an existing chat at Claude Fable 5.1?**

No, leave them where they are. On the Claude API, Claude Fable 5.1 can read `thinking` blocks (the model's saved reasoning from earlier turns) that were produced by Claude Fable 5, Claude Opus 5 and other earlier models. When you change the `model` field and resend the history, those blocks are kept and fed to Claude Fable 5.1, and they count toward your input tokens. The response's `input_transformations` field comes back as `[]`, meaning that nothing was removed. An upgrade of this kind needs no client-side work, and it behaves the same on every platform that offers both models.